Working prototypes took days and production-ready capabilities took weeks, with a team of 8 engineers doing the building. Those figures come from the CircleCI case study on claude.com. They describe how CircleCI developed Chunk, its autonomous agent that runs on Claude and resolves maintenance issues with minimal human intervention.